**`Couldn’t create a worktree on <host>` in the Claude Code Desktop app**

`Couldn’t create a worktree on <host>` appears in SSH sessions of the Claude Code Desktop app, with `<host>` replaced by the name of the machine you connected to. The error is shown as a card, and the card's details give the cause. Read those details first. After that, retry by selecting **Try again** or by sending a message in the session.